Three days after backing up self-hosted Claude Managed Agents, you add workers of your own and create an environment key for them to authenticate with. Restoring that backup erases the key, because it did not exist when the backup was taken. The workers need a new credential, and `cma-server-admin mint-key` issues it against the restored server at `http://127.0.0.1:8400`:

```bash
echo "$ANTHROPIC_API_KEY" | ./cma-server-admin mint-key \
  -base-url http://127.0.0.1:8400 -env <env-id> -key-file -
```

Replace `<env-id>` with the ID of the workers' environment.